**Q: Is it true that the S&P Global earnings preview skill saves its computed numbers along with the formula and inputs behind each one?**

That is correct. At the end of Phase 6, the `earnings-preview-single` skill has Claude write all derived values to `/tmp/earnings-preview/calculations.csv`. The columns are ticker, metric, value, formula and components, so each result sits beside its formula and inputs. A sample from the skill, which is part of the S&P Global plugin in Anthropic's financial-services repository:

```
ticker,metric,value,formula,components
D,gross_margin_Q3_2025,32.5%,gross_profit/revenue,"gross_profit=1238100000,revenue=3810000000"
D,revenue_yoy_Q3_2025,+9.3%,(Q3_2025-Q3_2024)/Q3_2024,"Q3_2025=3810000000,Q3_2024=3486000000"
```

According to the skill, this file "becomes the single source of truth for all numbers in the report."